"Claude Code Agent" differs from the allowed "Claude Agent" by one word, and that word changes its status. Under the branding guidelines for Claude Managed Agents (beta), a partner may use "Claude Agent" but may not use "Claude Code" or "Claude Code Agent". The restriction extends from text to imagery. Claude Code-branded ASCII art, meaning pictures drawn with text characters, is not allowed, and neither are visual elements that mimic Claude Code.